**Getting a plan from Claude before work starts in Claude Code**

Before a large change, you may want Claude to lay out its approach first and do the work afterward. Claude Code provides this through `/plan`, which produces the plan either in plan mode or in a sidebar. Naming the task is optional. To start planning with a specific job, put its description after the command, as in `/plan fix the auth bug`.